A suspended Sandbox comes back when someone sends a message to its session after the session's worker has exited. The CMA API responds by putting the work item on the environment's queue once more, under an id that has been seen before, because work ids and session ids are identical. With the earlier pod's worker gone, the repeated id gets a new handoff that resumes the Sandbox. `cma-dispatcher` from anthropics/anthropic-cli performs that handoff.